**How to Supply Credentials and a Workspace for One `ant` Command**

Several global flags of the `ant` CLI, the Claude API's command-line tool, control the identity and workspace behind a single request.

**Pick a named profile.** Pass `--profile` followed by the profile's name. It applies to that command. With the latest version of `ant`, the profile wins over the `ANTHROPIC_API_KEY` and `ANTHROPIC_AUTH_TOKEN` environment variables if they are set.

**Pipe in a secret.** `--api-key-stdin` reads an API key from standard input, and `--auth-token-stdin` does the same for a bearer token. Either flag reads standard input to the end, which leaves nothing for a request body, so the body must be given with flags:

```bash
printf '%s' "$KEY" | ant beta:agents create \
  --api-key-stdin \
  --name "My Agent" \
  --model '{id: claude-opus-5-6}'
```

Agents are a beta resource, which is why the command starts with `beta:`.

**Name a workspace.** For an API key scoped to the organization, add `--workspace-id` with an ID of the form `wrkspc_...`. The CLI sends the value as the `anthropic-workspace-id` header. Setting the `ANTHROPIC_WORKSPACE_ID` environment variable has the same effect. Admin API commands are a special case: they have a `--workspace-id` of their own, and it names the workspace being managed.

**Use the Google Cloud flags on that platform.** For Claude Models on Google Cloud (Anthropic managed), leave out `--workspace-id` and `--base-url` (the flag that overrides the API base URL). Four flags take their place: `--google-cloud-project`, `--google-cloud-workspace-id`, `--google-cloud-location` and `--google-cloud-base-url`.